The **Download** icon saves a file from a project that you added to Claude from the standalone Claude Science app. To reach it, open the project on claude.ai or in the Claude desktop app, select **Files** or **Context** (whichever one you see), and open the file. Certain file types can't be downloaded, `.exe` and `.js` among them.